Testers of a scheduling board complain that when they move a card they cannot tell whether they have grabbed it, where it will land, or why it sometimes jumps back. The UX designer assigned to fix this wants a cue for each moment. The Canopy build plan, which specifies a JIRA-like app in Anthropic's archived riv2025-long-horizon-coding-agent-demo repository, breaks drag-and-drop feedback into five stages. On pick-up, the item scales to 1.02 with more shadow and a slight rotation over 100ms. While it is dragged, its opacity drops to 0.9. The drop target shows a border highlight and a background tint. On drop, the item scales back and snaps into position with a 200ms spring. An invalid drop plays a 300ms shake animation, which tells the user that the move was refused.